**The prefix check failure test before a Claude Fable 5.2 migration**

The prefix check failure test finds edits to `system`, `tools` or earlier messages that would cause 400 errors on Claude Fable 5.2. Run it before switching production traffic, against the model in use now: Claude Fable 5.1 or Claude Opus 5.5. If you use the MCP connector without pinning a server's tool list, repeat it against `claude-fable-5-2`. A tool list that changes between requests is an edit for Claude Fable 5.2 thinking blocks, but not for blocks from Claude Fable 5.1 or Claude Opus 5.5.